The `status` skill of Anthropic's legal-clinic plugin (in anthropics/claude-for-legal) builds a client-facing update around four items. It reports what has happened since the client last heard from the clinic, states what is happening next and when, says what the client needs to do if anything, and explains how to reach the clinic. The letter template labels these parts "What's happened," "What's next," "What you need to do" and "How to reach us."